**Which exceptions should I catch around `query()` in the Python Agent SDK?**

I'm new to this SDK, and my script crashes with a traceback whenever something goes wrong. What can I catch, and where does the `try` go?

**Answer:** Put the `try` around the whole `async for` loop. The `claude_agent_sdk` package exports error types that you can import, four of which are `CLINotFoundError`, `ProcessError`, `ResultError` and `CLIJSONDecodeError`. Catching `ResultError` needs Python Agent SDK 0.2.140 or later, and it must be listed before `ProcessError`, its parent class.

```python
import asyncio
from claude_agent_sdk import (
    query, CLINotFoundError, ProcessError, ResultError, CLIJSONDecodeError,
)

async def main():
    try:
        async for message in query(prompt="Hello"):
            print(message)
    except CLINotFoundError:
        print("Claude Code CLI not found")
    except ResultError as e:
        print(f"Error result: {e}")
    except ProcessError as e:
        print(f"Exit code: {e.exit_code}")
    except CLIJSONDecodeError as e:
        print(f"Parse failure: {e}")

asyncio.run(main())
```